A team may prefer not to write an agent loop, execute tools, or operate a runtime for its Claude-based agent. One build path puts the hosting of all three pieces with Anthropic, so it offloads more implementation than the Messages API or the Claude Agent SDK does. The name of this path is Claude Managed Agents.